**Collecting your own spans together with Claude SDK spans in C#**

A C# service that surrounds Claude API calls with its own OpenTelemetry spans has two span sources: the Anthropic C# SDK and the service's `ActivitySource`, the .NET object that starts its spans. The tracer provider should listen to both. Use the same string that was given to the `ActivitySource` constructor:

```csharp
using var tracerProvider = Sdk.CreateTracerProviderBuilder()
    .AddSource("MyService")
    .AddSource("com.anthropic.sdk.csharp*")
    .AddConsoleExporter()
    .Build();

var source = new ActivitySource("MyService");
```

Both names are registered through `AddSource`.